`content_block_stop` and `message_stop` are completion events on a `MessageStream`, the iterable from `client.messages.stream()` in the Anthropic Python SDK. The first fires once a full ContentBlock object has been accumulated and carries it in `event.content_block`. The second fires once a full Message object has been accumulated and carries it in `event.message`.

```python
async for event in stream:
    if event.type == "content_block_stop":
        event.content_block  # ContentBlock
    elif event.type == "message_stop":
        event.message  # Message
```